**Which cache lifetimes can the advisor use?**

*There are long pauses between turns in my app, often well over five minutes. Can the advisor's prompt stay cached for longer, and what do I get if I leave settings out?*

On the Claude API advisor tool (beta), the optional `caching` field controls caching of the advisor model's own prompt. It has the same shape as a cache breakpoint, and `ttl` accepts `"5m"` or `"1h"`. For long pauses, pick the hour:

```json
{
  "type": "advisor_20260301",
  "name": "advisor",
  "model": "claude-opus-5-5",
  "caching": {"type": "ephemeral", "ttl": "1h"}
}
```

The two omissions behave differently. Leaving out `ttl` gives the default of `"5m"`, as in `"caching": {"type": "ephemeral", "ttl": "5m"}`. Leaving out `caching` entirely means that the advisor's prompt is not cached.